At an architecture studio, a help desk technician has been told that staff will get a company-managed version of Claude on their Apple phones and tablets. He wonders whether he should look for a new setting inside the app people already know or prepare everyone for a different download.

The answer is a different download. Claude for Intune, which Anthropic announced as available on October 5, 2026, is a separate Claude app for iPhone and iPad. Employees find it listed as "Claude Intune" in the App Store or in their Company Portal. His instructions to staff should name that listing and tell them to install it once the IT team has finished setup.